**Getting a copy of a badge or putting it on a profile**

Saving a Claude Academy completion badge as a file, or showing it on LinkedIn, is something learners do themselves with nothing to request from support. The control for a saved copy is Download PDF, and the one for the profile is Add to LinkedIn. Both become available after opening the badge. All earned badges are gathered in one place at academy.claude.com, the page called Your learning.